**Memo to a new teammate: calling the Claude API over raw HTTP**

Our integration talks to the Messages API directly, without the Anthropic SDK, so several jobs fall to our own code.

The first is connection health. The SDK sets a TCP keep-alive socket option, and it also validates that a non-streaming request is not expected to run past a 10-minute timeout. We get neither automatically. Set TCP socket keep-alive on our sockets, which can reduce the damage from idle connection timeouts on some networks.

Keep-alive is no reason to send a big `max_tokens` on a plain request. A network may drop an idle connection after a variable period, and the call then fails or times out with nothing back from Anthropic. Send long work, especially anything beyond 10 minutes, through the streaming Messages API or the Message Batches API.

The second job is faithful replay during tool use. When we send Claude's assistant turn back, each `thinking` and `redacted_thinking` block has to match what the API gave us. That includes a block whose `thinking` field is empty, however useless it looks. If you write a filter that selects content blocks by type, list both of those types in it. A mismatch can produce a 400 `invalid_request_error`.

The third job is traceability. Every response has a `request-id` header with a unique value, for example `req_018EeWyXxfu5pfWkrYcMdjWG`, and error bodies repeat it under `request_id`. Write it into each log line for the call, and paste it into any support request so the issue can be resolved faster.